**Moving from a long-term to a short-term Bedrock token: does the required IAM access change?**

*Experienced with IAM, new to `bedrock-mantle`.*

The required permissions stay the same. For either type of bearer token (Amazon Bedrock API key), calling Claude in Amazon Bedrock takes both of these:

```
bedrock-mantle:CallWithBearerToken
bedrock-mantle:CreateInference
```

What changes is the identity that has to hold them. A long-term token carries the permissions of the IAM user that it belongs to, while a short-term token carries those of the IAM identity that generated it. Before you switch, confirm that whichever identity will generate the short-term token has both permissions.